**Q: Shopify plugin for Claude: how many tools, covering what?**

It lists 24 tools on its page in the Claude marketplace. Products and collections have five tools each, such as `create-product` and `create-collection`. Orders have two (`list-orders` and `get-order`), and so does inventory (`get-inventory-levels` and `set-inventory`). Customers, discounts, analytics and images have one apiece: `list-customers`, `create-discount`, `run-analytics-query` and `upload-image`. Two tools work at the level of the shop, `get-shop-info` and `switch-shop`. The remaining four are GraphQL tools: `graphql_schema`, `graphql_query`, `graphql_mutation` and `validate_graphql_codeblocks`.